The `workflows` default on the `multiagent_20261001` type is enabled, yet the recommended way to configure a Claude Managed Agents (beta) agent is to write the member out anyway:

```json
"multiagent": {"type": "multiagent_20261001", "workflows": {"type": "enabled"}}
```

With this block, the agent can write a dynamic workflow, a program that runs many agents in phases, and the server executes it in the background. The same default means that turning the feature off takes an explicit `workflows: {"type": "disabled"}`. The type is not accepted on Amazon Bedrock.